A mod is a Claude Code plugin that includes a hook module. Hooks in such a module are written as JavaScript functions, which run inside Claude Code and can draw in its interface. A plugin declares the module by listing the module file under a `modules` key in `hooks/hooks.json`, the same file at the plugin root that holds its other hooks.